Enabling async tools on a Claude Managed Agents session, which lets the agent continue while tool calls run, comes with three trade-offs. First, the client has to answer tool calls in a different way than it does for a session without them. Second, an approval (a tool call waiting for someone to allow or deny it) holds only that one call, and the agent itself isn't held. Third, the feature can add to both runtime and token cost.